**Do I need a separate code path in my Compliance API transcript exporter for orgs on customer-managed encryption keys?**

Only for the failure case. Organizations that use customer-managed encryption keys receive local session transcripts as usual while the key is usable, so normal retrieval needs no change. While the key cannot be used, the two kinds of call diverge. The messages endpoint answers with 503 Service Unavailable instead of transcript content, but session metadata is still listed. A successful session listing therefore doesn't prove that transcripts are available, and your exporter should expect to see sessions whose messages it can't fetch during that period.